**`event_deltas[]` works on every thread's stream**

`event_deltas[]`, the query parameter that turns on live previews in Claude Managed Agents (beta), is accepted by thread streams as well as by the session-level stream. Every session thread in a multiagent session has an event stream of its own, and the allowed values there are identical: `agent.message` and `agent.thinking`. Repeat the parameter once per event type. Any other value returns a 400 error.

```text
GET /v1/sessions/{session_id}/threads/{thread_id}/stream?event_deltas%5B%5D=agent.message
```